Interrupting a multi-step task in Claude Code has one of three outcomes. The turn restarts if the work was being done by subagents (workers Claude spawns) or skills (instructions Claude follows). The teammates carry on running if it was an agent team. The run can be resumed in the same session if it was a dynamic workflow, the background script that coordinates many agents. Paid plans, the Anthropic API, Amazon Bedrock, Google Cloud's Agent Platform and Microsoft Foundry provide workflows; Pro needs them enabled in `/config`.